An engineering lead at a pet supplies retailer, Wen, is wary of support tools that lock a company into one AI provider and hide how well it works or what it costs. Asked to review a helpdesk vendor, she starts with two questions: who picks the underlying model, and can she see the numbers?

Richpanel answers both in its Claude marketplace listing, Richpanel AI, under the heading "Open about models and cost." Richpanel customers choose the model their AI runs on, and the options are Claude, GPT or Gemini. Richpanel also says it publishes how each model performs and what it costs. For Wen, that means her company would select among the three model families itself, and could consult Richpanel's published performance and cost data when making that choice.